Idle time in self-hosted Claude Managed Agents keeps accumulating on days when idle cleanup is off. Idle cleanup is the feature that deletes a session's `/workspace` files after a set idle period, and disabling it for a rollback doesn't reset or pause any session's count. When you apply the limit again, every session already beyond it can lose its files within minutes.